**Review: a Docker Compose script for a compromised Claude Enterprise MCP tunnel**

The submitted draft for the tunnel stack's host:

```bash
docker compose down -t 0
docker compose logs --timestamps > ~/tunnel-logs.txt
```

**Order.** Logs come first, and the stop must wait until an Owner has archived the tunnel. Taking the stack down earlier could leave an attacker's tunnel client as the sole connection. Once the archive is confirmed, stop right away; open calls are cut.

**Log command.** It needs the `umask 077` wrapper. Log files can hold sensitive data, so copy each one to a safe system without delaying the stop. Limit log saving to 1 minute.

**Working directory.** Docker Compose commands run in the install's deployment directory.

**Other projects.** The draft handles one project. If `docker compose ls -a` lists others from the deployment directory, each needs its own log capture, with `-p <name>` placed before `logs` and a different file name, and its own stop.

The corrected sequence, where `<name>` is a further project:

```bash
# Save logs
(umask 077; docker compose logs --timestamps > ~/tunnel-logs.txt)
docker compose ls -a
(umask 077; docker compose -p <name> logs --timestamps > ~/tunnel-logs-<name>.txt)

# Only after the Owner has archived the tunnel
docker compose down -t 0
docker compose -p <name> down -t 0
```

Keep the two halves separate, because the second depends on word from the Owner.